**Q: I set a plugin to `false` in `~/.claude/settings.json`, but Claude Code keeps loading it. `/plugin` says "Disabled in ~/.claude/settings.json but still loads". Is my setting being ignored?**

Your setting is being outranked. Claude Code shows `Disabled in ~/.claude/settings.json but still loads` on a plugin's row, in both `claude plugin list` and the `/plugin` panel, when your user settings say `false` and a source with higher precedence says `true` for the same plugin.

Read the rest of the row, because it names the source that wins. A typical ending is `— project settings enable it, which overrides your user setting`, which tells you the project's settings turn the plugin on. In that case, set the plugin's id to `false` in `.claude/settings.local.json`, which takes precedence over the project file.